**Do project settings follow me after `/cd`?**

*If I switch a running Claude Code session to another directory with `/cd`, whose settings apply, the old folder's or the new one's?*

The new one's, on Claude Code v2.1.246 or later, which is the minimum version for this behavior. Once `/cd` moves the session, Claude Code reads both project files, the shared `.claude/settings.json` and the personal `.claude/settings.local.json`, from the directory you moved to.

The local file is still placed by its usual rules. Inside a git repository that means the repository root, or the main checkout's root in a worktree. It stays with `.claude/settings.json` outside a repository, on Windows, when the root is your home directory, or when your user doesn't own the root or its `.git` or `.claude` entry.